An energy company runs its maintenance-log connection to Claude Enterprise from two clusters, plus one stopped install. The installation token has been revoked, and an engineer asks whether anything that token did is still in effect.

It can be. Revoking an MCP tunnel setup token doesn't remove a certificate authority (CA) that the token added, so a check follows once for each token:

1. Print the CA fingerprint of every install of the tunnel, including stopped ones and any that share a cluster or host. On Helm, use each install's own name and cluster context. On Docker Compose, use its own deployment directory.
2. Ask an Owner to compare the fingerprints with **Certificates** on the tunnel's page.

An added host uses its first host's CA. A forward proxy's CA isn't expected among them.